**Is there a gcloud one-liner for the identity token I'd exchange for Claude API access? I'd rather not hand-write the metadata request.**

Yes. The gcloud CLI can print a Google identity token suitable for Workload Identity Federation (WIF), the mechanism that trades it for a short-lived Claude API access token:

```bash
gcloud auth print-identity-token \
  --audiences="https://api.anthropic.com" \
  --include-email
```

It's an alternative to calling the metadata server over HTTP. The `--audiences` flag takes the audience you register on the Anthropic side, `https://api.anthropic.com` in this example; the flag name is plural. Keep `--include-email` as well, because an Anthropic federation rule for a Google service account should match the token's `email` claim together with its `sub` claim.